**I remember the MSCI Connector for Claude having a help tool plus some "pci" and "tpm" ones. Three of each, right? What are the exact names?**

Your count is right: the MSCI Connector's Claude marketplace listing shows three tools with `pci` in the name and three with `tpm`. The help tool is `get_pa_help`. The `pci` tools are `get_pci_user_profiles`, `get_pci_analysis_context` and `get_pci_measure_detail`. For `tpm`, the names are `get_tpm_logins`, `get_tpm_context` and `get_tpm_transparency_analysis`. All seven begin with `get_`. They are part of the 24 tools in the connector, which MSCI says offers entitlement-based access to its proprietary data and analytics.